**I'm a bit lost: there seem to be two flavors of Claude on Google Cloud. Ours is the Google managed one. What models can we use if we offer Enterprise Frontier Safeguards to our customers?**

Your options on Claude Models on Google Cloud (Google managed) are Claude Fable 5.2, Claude Fable 5.1 and Claude Fable 5, and no other model is listed. That applies to Enterprise Frontier Safeguards (EFS) for customer traffic, where eligible customers' safety data goes in a bucket that you or they hold. It's in beta on the Messages API. The other flavor, Claude Models on Google Cloud (Anthropic managed), reaches further. It supports those Fable versions plus Opus, Sonnet and Haiku models, 16 in total, also in beta on the Messages API.